**Using an API key in Claude Code for one terminal session**

A subscriber who needs a specific API key only occasionally can supply it to Claude Code for a single terminal session. During that time, billing moves from the subscription to the key's API account at pay-as-you-go rates. Windows PowerShell uses a direct assignment:

```
$env:ANTHROPIC_API_KEY="your-api-key-here"
```

Windows CMD uses `set`:

```
set ANTHROPIC_API_KEY=your-api-key-here
```

macOS and Linux use `export`:

```
export ANTHROPIC_API_KEY='your-api-key-here'
```

Each command temporarily defines the environment variable `ANTHROPIC_API_KEY`.